Before Claude can run code against `data.csv`, the file must reach Anthropic through the Files API and the user message must refer to it by ID. The request also needs the code execution tool in `tools`. Using the Anthropic Python SDK with `claude-opus-5-6`:

```python
from pathlib import Path
import anthropic

client = anthropic.Anthropic()
file_object = client.files.upload(file=Path("data.csv"))

content = [
    {"type": "text", "text": "Find the rows with the highest values in this CSV"},
    {"type": "container_upload", "file_id": file_object.id},
]
response = client.messages.create(
    model="claude-opus-5-6",
    max_tokens=4096,
    messages=[{"role": "user", "content": content}],
    tools=[{"type": "code_execution_20250825", "name": "code_execution"}],
)
```

The second item in `content`, which carries the `file_id`, is a `container_upload` block.